**My colleague says the Affinity MCP server is only good for speeding up boring chores. Is that the whole story?**

That is only half of it. The Affinity MCP server, which links Claude to the Affinity by Canva desktop app, is described on its Claude marketplace listing as saving time in two ways. One is what your colleague has in mind: automating repetitive tasks, with naming layers and batch image edits given as examples. The other is creating entirely new Affinity tools and workflows. According to the listing, these can be saved and reused when you need them, and favourite workflows can be kept as scripts in Affinity's Scripting panel.